**Is being an admin enough, or does the token need something too?**

*Asked by a platform engineer:* My account has the admin role, so I assumed any access token of mine would work for connecting our Google Cloud Storage bucket through the Admin API. True?

**Answer:** The role is only half of it. For Enterprise Frontier Safeguards (EFS, in beta) customer-owned storage setup, every Admin API request needs an access token with the `org:admin` scope, and the account that the token belongs to must have the admin role. Check both: the scope on the token and the role on the account.

Plan for expiry as well. The token is short-lived, so a setup session can outlast it. When a request comes back with a 401 error, get a new token and use that one.